# Self-test: match the job to the federation rule scope

In Workload Identity Federation on Claude Platform, each federation rule has an `oauth_scope` that sets what its access tokens can call. Name the scope for each job, then compare with the answers.

1. A backend currently uses a workspace API key to run Managed Agents sessions and manage Skills. It should keep the same access after federating.
2. A scheduled job rotates the token of an MCP tunnel and registers a new CA certificate.
3. A review tool reads flagged messages that come from several workspaces.

**Answer 1: `workspace:developer`.** This scope matches what a workspace API key has in the same workspace. It opens all non-administrative Claude API endpoints there: Messages, including streaming and token counting, plus Models, Managed Agents and their sessions, Files, and Skills.

**Answer 2: `workspace:manage_tunnels`.** It grants the MCP tunnels API. A token can create, list and get tunnels, register and archive CA certificates, reveal and rotate the tunnel token, and archive tunnels. If you create the rule from the create-tunnel modal window in the Claude Console, the modal locks the scope to this value.

**Answer 3: `flagged_messages:read`.** It grants the Safety Cases API endpoint that reads a flagged message from any workspace in the organization. Three requirements come with it. The rule's service account must hold the `admin` organization role. An organization admin has to create the rule in the Claude Console. Nobody but an organization admin can edit the rule or change its issuer's signing keys.